# The `anthropic_organization` Data Source in the Anthropic Terraform Provider

The Anthropic Terraform provider manages an Anthropic organization and its Claude Managed Agents resources as code. It offers both resources and data sources, and the Terraform Registry has a reference page for every one of them. One of the data sources, `anthropic_organization`, describes the Organization itself.

## Schema

The schema of `anthropic_organization` is short. It consists of a single group, headed Read-Only, with two attributes:

| Attribute | Type | Description |
|---|---|---|
| `id` | String | ID of the Organization. |
| `name` | String | Name of the Organization. |

Read-only means that a configuration reads these values and does not set them. The `id` attribute supplies the identifier of the Organization, while `name` supplies what the Organization is called. Both values are strings.

## Release status

This data source belongs to a provider in public beta. Anthropic describes the provider as beta pre-release software, provided under your agreement with Anthropic, such as the Commercial Terms of Service, and under the Beta Services section of the Service Specific Terms. Anthropic also warns that, as development continues, there may be breaking changes that require updates to your configuration.

## Where the documentation lives

Full documentation for the provider is at platform.claude.com/docs/en/cli-sdks-libraries/sdks/terraform. The per-resource and per-data-source reference pages are on the Terraform Registry at registry.terraform.io/providers/anthropics/anthropic/latest/docs.